An IAM change made during sign-up for Claude Platform on AWS does not always take effect immediately. For that reason, the first submission of the sign-up form in the AWS Console can be reported as a failure, and the fix is pressing **Continue** once more. The banner that signals this situation reads "Sign-up failed: Failed to enable OutboundWebIdentityFederation".